Sections 6-7 of a generated clinical trial protocol are saved in a newly created file named `waypoints/03_protocol_intervention.md`. That file comes after a check that Step 2 has finished, a reading of the protocol template and shared guidance, and the synthesis of the intervention-specific content. Once it is written, the protocol metadata tracking file is updated. This sequence is Step 3 of the clinical-trial-protocol skill, published in Anthropic's anthropics/healthcare GitHub repository.